**Lowercase or capitalized? Listing session resources in five languages**

To read back a session's repository resources and their IDs in Claude Managed Agents (beta), five SDK languages use one of two spellings of the same path. Either spelling maps to the endpoint `GET /v1/sessions/{session_id}/resources`. Go and C# capitalize each segment, while Ruby, TypeScript and Python keep the segments lowercase:

- Go, C#: `client.Beta.Sessions.Resources.List()`
- Python, TypeScript, Ruby: `client.beta.sessions.resources.list()`